Two import paths cover a hand-written browser driver in the Anthropic TypeScript SDK, whose browser toolset is in beta. For the shapes of what Claude asks a driver to do, use the resources path shown below. For the class you extend (`BetaAbstractBrowserToolset20260801`), the error a URL policy throws (`ToolError`), and the types `BetaBrowserNavigateResult`, `BetaScreenshotResult`, `BetaBrowserToolsetOptions`, `BetaToolsetCallContext`, and `BetaURLContext`, import from `@anthropic-ai/sdk/helpers/beta/toolsets`.

```typescript
import type {
  BetaBrowserLeftClickInput,
  BetaBrowserNavigateInput,
  BetaBrowserScreenshotInput
} from "@anthropic-ai/sdk/resources/beta";
```